**Our Claude Enterprise MCP tunnel worked fine last month. I reran setup, and now our Owner sees an extra CA in claude.ai. Is that normal?**

It signals a loss. When an MCP tunnel install was working earlier and an Owner (Owner or Primary Owner) finds that setup added a new certificate authority (CA) under **Certificates** on the tunnel's page, the CA your install had stored is gone. Setup keeps a stored CA when it finds one, for example in the `mcp-tunnel` Secret on Helm or in `data/` on Docker Compose. The repair is to move the install over to the CA that setup added. For a research preview tunnel, this repair applies only on release 3.0.0 or later.